Tools that depend on getting an answer, `AskUserQuestion` among them, can be taken out of a Claude Code run that nobody is attending. In the same kind of run, elicitation requests from MCP get cancelled, except when an `Elicitation` hook supplies the response. Claude Code does both of these things, without consulting a permission host such as a `--permission-prompt-tool` MCP tool, when the non-interactive `claude -p` command includes `--permission-prompts none`.